An expensive real eval does not need to run in each round of tuning a Claude-powered app. It needs one run, at the finish, on the variant that won. During the rounds a cheaper score based on the app's behavior can guide the changes, as long as the substitution is stated openly from the start. `/claude-api hillclimb` calls that stand-in a behavioral proxy and accepts it when per-round measurement of the true outcome costs too much.